**The dynamic workflows setting on the Claude Code admin settings page**

The Claude Code admin settings page, at claude.ai/admin-settings/claude-code, lets an admin turn off dynamic workflows. That setting has a gap: it doesn't reach sessions in which `ANTHROPIC_BASE_URL` points at an LLM gateway. Developers in those gateway sessions can still run dynamic workflows. Closing the gap takes a key in a managed settings file or MDM policy, such as `disableWorkflows` set to `true`.